**An activity stamped exactly on the hour: which of my back-to-back Compliance API polling windows gets it?**

The later one, provided you build the windows the recommended way. When polling the Compliance API Activity Feed by time window, set the lower bound with `created_at.gte` and the upper bound with `created_at.lt`, then reuse each window's `lt` value as the next window's `gte`:

```text
window 1: created_at.gte=2026-04-20T07:00:00Z  created_at.lt=2026-04-20T08:00:00Z
window 2: created_at.gte=2026-04-20T08:00:00Z  created_at.lt=2026-04-20T09:00:00Z
```

An activity at 08:00:00 is outside window 1 and inside window 2, so the windows tile with no gap and no overlap. Tiling doesn't guarantee completeness, though. An activity that is indexed after its window has closed never appears in a later window.